**`using NonBeta = Anthropic.Models.Messages;`: how names resolve afterward**

`using NonBeta = Anthropic.Models.Messages;` gives the non-beta namespace of the Anthropic C# SDK a short qualifier instead of importing its names directly. Placed next to the normal beta import, it prevents the ambiguity error CS0104. From then on, `NonBeta.MessageCreateParams` means the non-beta request class, and `MessageCreateParams` without a qualifier means the beta one. The alias is needed only when a file also uses non-beta Claude API types.

```csharp
using Anthropic.Models.Beta.Messages;
using NonBeta = Anthropic.Models.Messages;
// MessageCreateParams          -> beta
// NonBeta.MessageCreateParams  -> non-beta
```